With a sprained wrist, Jonas types slowly. He has been speaking his requests into a notes app and pasting the text into Claude Code in his terminal.

Claude Code has voice dictation of its own, controlled by the `voice` setting, which turns dictation on and chooses how the dictation key behaves. The setting is unset by default, so dictation starts out off. Jonas doesn't have to edit JSON: running `/voice` makes Claude Code write the object for him. If he prefers to set it by hand, it can go in any settings file, whether user, project, local or managed:

```json
{
  "voice": {
    "enabled": true,
    "mode": "tap"
  }
}
```

Here `"tap"` means one press of the key starts recording and a second press sends. Voice dictation requires a claude.ai account.